A platform engineer at a game studio has written separate parsing code for plugin changes, billing top-up changes, ownership handovers and project events in Claude. Much of it repeats, and he wants one base record.

These activities from Claude's Compliance API endpoint `GET /v1/compliance/activities` share a common set of fields. Plugin update, prepaid auto-recharge, usage credit auto-reload, primary owner transfer and Claude project activities all have `actor`, which is an `APIActor`, `UserActor`, `UnauthenticatedUserActor` or one of 9 more actor types. They also share `type`, `id` and `created_at`, which are optional, and `organization_id` and `organization_uuid`, which are optional and nullable.

His base record should therefore accept all twelve actor types and tolerate missing or null organization fields. Type-specific fields such as `claude_project_id` or `new_owner_id` go on top.